**Q: New to this plugin. How does a Claude for Manufacturing skill decide whether to build a full HTML page or just answer me in chat?**

The test in the plugin's artifact style guide is what you will do with the output. A skill should build a page, called an artifact, when the result is something you will refer back to, print, take into a meeting, or hand to someone else. The guide's examples are a data quality report, a morning production report, a ranked diagnosis and a scored comparison. When the answer is a single number or one line, the skill should skip the page. In that case the chat reply is the deliverable, and the guide calls a page wrapped around one sentence noise.